# Sorting exercise: which edits can a resuming request make?

With Resumable Messages (a Claude Platform beta, header `resumption-2026-10-08`), a resuming request continues a stopped turn by appending blocks and sending the resumption token. Nearly everything else has to match the earlier request. Sort each proposed edit before reading the verdict.

| Proposed edit | Verdict |
|---|---|
| Raise `max_tokens` | Allowed |
| Switch `stream` on | Allowed |
| Pick another `service_tier`, `thread` or `server_timeout_minutes` value | Allowed |
| Refresh the authorization tokens in `mcp_servers` | Allowed |
| Change `cache_control` | Allowed, but not the top-level value on a thread continue request |
| Send the latest `container` ID | Allowed as an exception |
| Change `thinking.block_binding` | Allowed, with a risk |
| Drop a beta header | Not allowed |
| Use a different user profile | Not allowed |
| Tidy the text of a complete block | Not allowed |
| Alphabetize the keys in `tools` | Not allowed |

**The risky row.** A new `thinking.block_binding` setting can change the blocks that Claude sees. If that happens and the token came from a stop at `max_tokens` or at the server timeout, the API returns `resumption_request_changed`.

**The alphabetizing row.** Equal values aren't enough for `tools` and `output_config`; their JSON keys must also keep their order. The reordering can happen unintentionally, because some JSON libraries and databases do it on their own, and the request can then return `resumption_request_changed`.

**Anything unlisted.** Treat any other field as fixed for the turn. Besides the `container` ID, the only exceptions are the changes that Resumable Messages defines for use with other features and for refusals and fallback.